Web, iOS, and Android are the three platforms for which a user can get installation guidance through Claude when working on a GrowSurf referral or affiliate program. A developer with a website, an iOS app or an Android app can therefore ask about the platform that applies. The guidance comes from the GrowSurf plugin, as described on its page in the Claude marketplace.